**I'm hand-rolling a tile fetcher for the Access Transparency log. I assume the server hands me the full tile if I ask for a `.p/{width}` version that has since filled up?**

Don't rely on that. In the transparency log (beta, Compliance API), a partial tile, addressed with the `.p/{width}` suffix, is superseded as the tree grows. After the tile fills, a request for the earlier partial form can return `404` even though the full tile exists.

The tlog-tiles specification makes the fallback the client's job: on that `404`, request the full tile instead. Standard tlog-tiles clients already do this, but a hand-written fetcher has to implement it. The behavior is the same for hash tiles and for entry bundles.